A theater company's script-annotation tool gets tokens stamped with `"iss": "https://sso.backstage.local"`, a hostname that resolves only in the office. Renaming it would break other apps, yet the tool needs the Claude API.

No rename is needed for Workload Identity Federation, which exchanges an identity provider's JWT for a short-lived Anthropic access token. Register the internal address as `issuer_url` and supply the signing keys, the JSON Web Key Set (JWKS), in one of three ways:

- `inline` mode
- `explicit_url` mode
- `discovery` mode with `jwks.discovery_base` set

In each of these, Anthropic never fetches `issuer_url`. It compares the value as a string with the JWT's `iss` claim, so internal hostnames and non-standard ports are fine, though the two must be exactly equal. A `jwks.url` or `jwks.discovery_base` that Anthropic connects to still needs `https`, port `443` and a public hostname.